**Tracking capability grants on workspaces, roles and linked cloud accounts**

A workspace, a role, or a cloud account linked in the Verification Portal can gain or lose a capability grant, and each such change is logged in the Claude API compliance feed at `GET /v1/compliance/activities`. The record says which type of grant changed in the string `grant_type`, what kind of holder was affected in `principal_type`, and which holder it was in `principal_id`. Gaining a grant is logged as `org_capability_grant_added` (`OrgCapabilityGrantAdded`), while losing one is logged as `org_capability_grant_removed` (`OrgCapabilityGrantRemoved`).